**How can I see which of my MCP server's tools Claude actually picked up?**

Open the page of your custom connector in Claude (the MCP server you added by URL) and look under **Tool permissions**. Every tool your server advertises should be listed there, each with the name and description you gave it. Compare the list against your server's definitions, and read the wording as well as counting the entries. Those names and descriptions are what Claude reads when it decides to call a tool, so a missing tool or an unexpected description on that page is worth fixing before you move on to real calls.